`Elicitation` and `ElicitationResult` hooks in the TypeScript Agent SDK share the same set of `hookSpecificOutput` fields. After the required `hookEventName`, either one can set `action`, whose value is `"accept"`, `"decline"` or `"cancel"`, and `content`, which is a `Record<string, unknown>`. Both fields are optional.

```typescript
const output: SyncHookJSONOutput = {
  hookSpecificOutput: {
    hookEventName: "Elicitation",
    action: "decline",
  },
};
```